The logs of a school district's bus-routing assistant, written in Ruby, show nothing about the mornings when its stop-lookup tool broke. The developer expected the SDK to record the exception somewhere.

The assistant uses the Claude SDK's tool runner (beta), the helper that runs tools in a loop on Claude's behalf. Outside Python, no SDK logs a failed tool. The runner catches the exception and passes its message to Claude. To keep a record, catch the exception inside the tool function, log it, and then return or rethrow:

```ruby
begin
  find_stops(route)
rescue => e
  logger.error(e.full_message)
  raise
end
```

Here `find_stops` and `logger` belong to the app. TypeScript, C#, Go, Java and PHP tools need the same treatment. Python is the exception: its SDK writes the full exception, stack trace included, through the standard `logging` module whenever a tool raises an unhandled exception.